To get Claude talking to a greenhouse grower's irrigation-schedule tools, a developer looked up each Anthropic hostname from his terminal and pasted the numeric results into the site router, which understands only addresses and ranges. He would like a published list in place of his own lookups.

Anthropic's IP addresses page is that list. When a network filters by IP address, the Claude Enterprise MCP tunnel stack's connections to Anthropic need outbound TCP 443 allowed to the ranges that the page lists as inbound. The label can mislead: he copies the ranges marked inbound, yet the rule he writes on the router is an outbound one, and the stack needs no inbound firewall rules. The ranges apply to the connections to Anthropic, such as `tunnel-client` reaching `elm.relay.anthropic.com` and `maple.relay.anthropic.com`, and `setup` reaching `api.anthropic.com`.